Gabriel built a booking app for yoga studios. He wants his agent to do more than write a recommendation: it should cause a waitlist update inside the app that he wrote himself.

The launch-your-agent skill uses Claude Managed Agents custom tools for this case, when the agent must trigger something in the founder's own product. A custom tool is declared in `tools[]` with `type: custom`, and the declaration is part of agent creation rather than a separate API call. The tool's result is returned through this event:

```
user.custom_tool_result
```

The skill reaches this decision during the interview question about outputs. It adds the entry to `tools[]`, puts a note in the founder's interface plan, and shows the tool on the Tools card of the overview page. The official example it lifts from is CMA_gate_human_in_the_loop.